**Thinking display `"updates"` (beta)**

`"updates"` is a beta value for the `display` field of the Claude API's `thinking` setting, and it requires the `thinking-display-updates-2026-08-18` header. It keeps the model's reasoning hidden but returns, in readable form, the short progress notes that Opus 5.5 and Sonnet 5.5 write between tool calls. Those notes arrive as thinking, so under the default display, `"omitted"`, an agent's interface goes quiet while the agent works.